**Telling clients that an MCP server offers skills**

To support Skills, a Model Context Protocol (MCP) server has to announce more than the extension identifier. The `resources` capability MUST be declared too, so listing only one of the two falls short of the requirement. Inside `capabilities`, the server places `resources` next to an `extensions` object keyed by `io.modelcontextprotocol/skills`, as in this declaration for protocol revision `2026-07-28` or later:

```json
{"capabilities": {"resources": {}, "extensions": {"io.modelcontextprotocol/skills": {"directoryRead": true}}}}
```

Both declarations are made in `server/discover`.